Zero Data Retention (ZDR) eligibility for structured outputs on Claude Platform is qualified, and restrictions apply to Covered Models. Prompts are not stored, and neither are Claude's outputs. The JSON schema alone is cached, for up to 24 hours since its last use. Strict tool use (`strict: true` on tools) falls under the same terms because it uses the same grammar pipeline.